**Which stuck sessions need manual action**

Repairing a Claude Code `spawn-runner` hook doesn't unblock every stuck session in a self-hosted environment (Team and Enterprise public beta). Some stay put until the session's user sends another message or an Owner chooses **Retry**, and the **Activity** tab marks these **Failed**. Others need no intervention, because the next request to spawn an on-demand runner arrives automatically, and the tab marks these **Queued**.